# Questions and answers: starting a Claude Code project with no code

Projects in Claude Code are in public beta on Pro, Max, Ultra, Team, and Enterprise plans. In a project, Claude starts a thread for each task you send, and a cloud thread is one that runs as a cloud session.

**Is a repository required?**
No. Without one, cloud threads can still do research and write documents, and they can write and run code in a sandbox of their own.

**Where do the results go?**
Threads deliver their files to the project's **Context** tab.

**What if one task later needs a repository?**
Any cloud thread in the project can add a repository to itself when its task calls for one.

**How do threads get material to read?**
Add files and folders in the **Context** field of the **New project** dialog, or afterward in the **Context** tab.

**Will a 600 MB dataset upload?**
Not as one file. For uploads at claude.ai/code or in the desktop app, the largest single file is 480 MB. Each upload is also capped at 1,000 files and 2 GB at a time.

**What decides which sites and tools the threads have?**
The project's cloud environment does, because every new cloud thread starts in it. It defines the reachable domains, the environment variables, the network secrets added to requests, and what the setup script installs before Claude starts. A default environment is used until you choose one in **Project settings > Environment**.